# Infrastructure Questions About Claude Code, Answered

**Which data reaches Anthropic when Claude Code uses Bedrock or Vertex?**
Only essential telemetry, when two conditions hold: Claude Code is configured with Bedrock or Vertex, and `CLAUDE_CODE_DISABLE_NONESSENTIAL_TRAFFIC` is set. Model API requests all go straight to your Bedrock or Vertex endpoints.

**Must developers expose a secret key or access key to use those platforms?**
No. Anthropic's setup guides for Bedrock and Vertex cover how to avoid it. Taking Bedrock as the example, you can run `aws configure` to set up the AWS CLI, add the necessary configs, and then run Claude Code. Alternatively, Bedrock API keys, a new feature from AWS, allow Bedrock usage without full AWS credentials.

**Will Claude Code run through a corporate proxy?**
Yes, including proxies like LiteLLM, on the condition that the proxy supports the Anthropic API spec. Where the environment is restricted, port restrictions are a frequent source of problems.

**Does Claude Code filter public code or provide attribution for it?**
It does not, and neither public code filtering nor attribution is currently on the roadmap. BlackDuck is what some customers use for code scanning, although reports about its cost and its false positives have been mixed. Anthropic is aware that the missing capability holds back wider adoption for some customers and is looking into solutions.